**Can I skip the load balancer and run Claude apps gateway on Cloud Run using just its default URL?**

Yes, on one condition. Deploy with internal-only ingress (`--ingress=internal`) and leave `listen.public_url` in `gateway.yaml` as the service's `*.run.app` URL. That name normally resolves to a public address, which the `/login` private-network check rejects, so it has to resolve privately. For that, your network team must already be operating all three of these:

- a Private Service Connect endpoint for Google APIs
- a Cloud DNS private zone that resolves `*.run.app` to that endpoint
- on-premises routing to the endpoint

Cloud Run doesn't provision them. If they aren't in place, the alternative is an internal Application Load Balancer in front of the service.